Dog walkers glance at their phones for a second, so a walk-planning app wants a brevity reminder placed right after each forecast lookup, where Claude sees it before answering.

Injecting a follow-up message through the Python SDK's tool runner (beta), the helper that loops over Claude's tool calls, does this:

```python
for message in runner:
    if message.stop_reason != "tool_use":
        continue

    tool_response = runner.generate_tool_call_response()
    if tool_response is not None:
        runner.append_messages(
            message,
            tool_response,
            {"role": "user", "content": "Please be concise."},
        )
```

The `continue` skips turns that didn't stop for a tool. `generate_tool_call_response()` computes the tool result. Since `append_messages()` switches off the automatic append for that iteration, the assistant message and the result are passed along with the reminder. A turn without a tool call changes nothing, which lets the loop exit.